**A pause for review after Step 4**

Before a draft protocol is turned into a final document, the user gets three choices: review the protocol in an artifact, concatenate the final protocol by running Step 5, or exit and review later. The workflow does not proceed until one is picked. Claude is instructed to present these choices exactly as written, adding no alternatives of its own, once Step 4 has finished successfully. Anthropic's clinical-trial-protocol skill, in the anthropics/healthcare GitHub repository, calls this prompt the Protocol Completion Menu.